**The `model` field in SKILL.md**

`model` is an optional frontmatter field for Agent Skills that specifies which Claude model to use for the skill. It is one of the fields that Claude Code adds beyond the core set defined by the agent skills open standard. A skill remains valid without it, since only `name` and `description` are required. In the YAML frontmatter it takes one line:

```yaml
model: sonnet
```